The `data-consolidate` skill in Anthropic's Claude for Manufacturing plugin requires no connector. When connections exist, it reads the ERP, which can be Oracle NetSuite or Infor M3, a CMMS (maintenance system) connector, for which Limble is the worked example, and the Microsoft 365 export folder. The skill can run on files alone, and it can equally run on connectors alone.